**Q: My Claude Code mod opens a pane, and I'd love to test what happens when it closes. I tried to call `ui.close` straight from the test and got nowhere. What am I missing?**

A test can't fire a mods API call such as `ui.close` directly. The `$` that your test function receives acts as Claude Code: it fires events like `tool.call` or `command.run` through your hooks. It isn't the mods API that a hook receives, and `ui.close` belongs to that mods API.

To exercise the call, trigger it through your mod. For a pane, that could mean having the test press the button that closes it, so that the mod's own code makes the `ui.close` call. The same approach applies to other mods API calls in tests run with `claude plugin test`.